**Q: I love dropping a PDF into Claude.ai and getting a summary. Is there a worked example that does the same thing from code?**

Yes. The Claude Cookbook has a notebook titled "'Uploading' PDFs to Claude via the API," published by Anthropic on August 15, 2023. It recreates the PDF upload feature of Claude.ai using the Claude API and the Anthropic Python SDK, then tries it out by summarizing a long PDF.

The notebook installs the `anthropic` package, creates a client, reads a local PDF, encodes it as base64 text, and sends it to `claude-sonnet-5-5` in a document block alongside a written prompt. A document block is the piece of message content that carries the file. The notebook ends by printing the text of Claude's reply.